Sofia Smith, who has the Billing role in her company's Claude Console account, was preparing a monthly summary from the Claude Code page at platform.claude.com/claude-code. One backend engineer, Vivek, insisted he used Claude Code daily, yet his email address was nowhere in the report, and Sofia assumed she had filtered something wrong.

When a particular person fails to appear in Claude Code usage analytics, the fix is for that person to update Claude Code to the most recent version. Support for the analytics began with version 2.0.28, so an older install is the thing to rule out. Sofia asks Vivek to update manually from his terminal:

```
claude update
```

The Usage data refreshes daily, so she checks the report again the following day.